**Why mismatched part numbers are shown as provisional**

Dropping a row because the plan says `PN-4471-B` and the MES export says `4471B` makes output against plan look broken. Joining the two without a word applies a fix nobody approved. The middle course is to display the variance marked provisional, print the mapping verbatim (`4471B` → `PN-4471-B`, format drift), and request approval for each mapping, leaving rows and dependent totals provisional in the meantime. Mappings approved earlier, either in the consolidated dataset or under `### Approved normalizations` in the plant profile, are simply used. This is step 2 of `daily-production-report` in the Claude for Manufacturing plugin.